**True or false: five claims about Claude API limits**

**"Every 429 with type `rate_limit_error` means a rate limit was exceeded."** False. A ramp limit, which caps how fast an organization's token usage on a model can grow, returns that same error type. On the Messages API, look at `error.details.error_code`: the value `ramp_limit_exceeded` marks a ramp limit response.

**"A large prompt always counts in full toward a ramp limit."** False. Tokens read from the prompt cache are excluded, just as they are from the input tokens per minute (ITPM) limit. Uncached input and tokens written to the cache are counted. A 200,000-token document therefore counts when it is written to the cache and does not count when later requests read it from there.

**"Uploading files and downloading files use the same allowance."** True. The Files API has one limit per organization that covers upload, list, retrieve, download, and delete. That limit stands apart from the Messages API rate limits.

**"A higher usage tier allows larger Message Batches."** False among Start, Build, and Scale, where a batch holds at most 100,000 batch requests (the individual parts of a batch). What grows is the requests per minute limit, from 1,000 to 2,000 to 4,000, and the number of batch requests allowed in the processing queue, from 200,000 to 300,000 to 500,000.

**"Dividing fast mode traffic between Claude Opus 5.6 and Claude Opus 5.5 doubles capacity."** False on platforms where both models have fast mode (`speed: "fast"`). There, the two models share one fast mode rate limit.